`hcaptcha.com`, `*.hcaptcha.com`, and `assets-proxy.anthropic.com` support the `claude.ai` sign-in and approval pages, which open in the user's web browser in Anthropic API (1P) deployments of the Claude for M365 add-in, the ones that use Claude accounts. The hCaptcha domains run a browser check; if they are blocked, sign-in approval can fail with a message that the browser couldn't be verified. `assets-proxy.anthropic.com` delivers the pages' scripts and stylesheets; if it is blocked, the approval page can't finish loading and the sign-in can't be approved.